**Two ways to sign in to the local GitHub connector in Claude Desktop**

When Claude Desktop is deployed on third-party inference, it can run a built-in copy of GitHub's github-mcp-server on the user's device. This is the local GitHub connector, configured by a `managedMcpServers` entry whose `server` is `github`. How a user signs in depends on whether that entry has a `clientId`, the client ID of a GitHub OAuth app or GitHub App.

*With a `clientId`: the device flow.* The first time a user opens the connector, Claude Desktop displays a short code and opens GitHub's device-authorization page in the system browser. The user types the code there, reviews the access being requested, and approves it. Claude Desktop stores the resulting token encrypted on the device and keeps using it until it is revoked or the admin changes the entry's `name`, `host`, `clientId`, or `scope`. Clicking **Disconnect** in connector settings deletes it. Where GitHub issues the app tokens that expire, Claude Desktop renews the token with no new sign-in.

*Without a `clientId`: GitHub CLI.* This path exists in Claude Desktop 20.10192.0 or later. The user runs `gh auth login` on the device, adding `--hostname` and the host's name for GitHub Enterprise Server or a tenant on `ghe.com`. The user then connects the GitHub connector, and Claude Desktop asks **Connect with your GitHub CLI sign-in?**, naming the GitHub account. The user clicks **Connect**.

The two paths differ in who holds the token. In the CLI path GitHub CLI keeps it. Claude Desktop saves the user's answer and the account's name, and reads the token from GitHub CLI each time the connector starts. If GitHub CLI is later signed in to a different account, the user has to connect again.